**Q: How does Semgrep's leadership think AI-written code should be kept secure?**

Semgrep co-founder Drew Dennison gave his view in Anthropic's case study, starting from a prediction: as software development becomes more accessible, less experienced engineers will generate more AI-written code. He asked how to keep that code secure and answered with two requirements: "We need security tools embedded directly in the AI's generation process, plus verification systems to audit code in the chain of thought." The first requirement places security tooling inside the process by which the AI writes code, and the second adds auditing. Both are Dennison's statement of what is needed, part of Semgrep's vision of a future where AI both creates and secures software.